Workspaces, API keys and rate limits each have endpoints in the Claude Admin API, and only Claude Console (Claude Platform) organizations can call them. A Claude Enterprise (claude.ai) organization has no access to these three sets, even though it uses the same Admin API base path, `https://api.anthropic.com/v1/organizations/`, for the endpoints that it does have, such as members, invites and groups.